**Which account types is the CVP constrained product announcement listed for?**

Enterprise and API. The Claude changelog entry titled "Cyber Verification Program now takes constrained product applications" lists those two account types. It files the change under the Safeguards feature and the Security department. The entry announces that organizations can apply through Anthropic's Cyber Verification Program (CVP) to offer constrained products, which are products built on Claude for defensive security work whose customers can't direct the model or see its raw output. An organization can apply in the Verification Portal once it is approved for a CVP tier.